**Briefing: the Honeycomb connector for Claude**

Honeycomb has a listing in the Claude marketplace, at claude.com/marketplace/plugins/honeycomb-connector. The listing's one-line summary is "Query and explore observability data and SLOs". SLO stands for service level objective. An "Add to Claude" link on the listing opens in a new tab.

The data that Claude queries and explores through the connector sits in the user's own honeycomb.io account. According to the listing, that observability data can come from OpenTelemetry or from dozens of other sources.

Claude gets 13 tools from the connector. Sorted by how their names begin, they fall into three groups.

Eight names start with `get_`:

- `get_dataset`
- `get_dataset_columns`
- `get_environment`
- `get_query_history`
- `get_slos`
- `get_team_info`
- `get_trace`
- `get_triggers`

Two names start with `list_`:

- `list_datasets`
- `list_environments`

The other three share no prefix:

- `feedback`
- `run_unsaved_query`
- `search_columns`

Datasets and environments each appear under both prefixes. The singular form follows `get_` in `get_dataset` and `get_environment`, while the plural follows `list_` in `list_datasets` and `list_environments`. The SLOs mentioned in the listing's summary show up in one tool name, `get_slos`.